`MFG_MARGIN_RULES` defines the JSON shape that margin rules take in the Claude for Manufacturing plugin. It has a `default`, plus `by_customer` and `by_job_type` overrides, and each number is a fraction of price:

```json
{"default":0.32,"by_customer":{"EXAMPLE-AEROSPACE":0.28},"by_job_type":{"prototype":0.45}}
```

When a plant states a rule that does not fit this shape, the rule is recorded as said and put on the gaps list. It is never forced into the JSON.